**Q: My Claude Code mod test throws `on("ui.render") after the test first called $`. What did I do wrong?**

A: You registered a stub too late. In a TypeScript test run with `claude plugin test`, the test function receives `$`, which acts as Claude Code and fires events through your mod's hooks, and `on`, which registers stubs (hooks that answer in Claude Code's place). Every `on` call has to come before the test's first call on `$`. Calling `on` after that point throws the kind of error you saw. Move all stub registrations to the top of the test body, as in this order:

```typescript
on('tool.call', () => ({ result: 'ok' }))
on('ui.render', () => ({ type: 'Text', props: {}, children: ['drawn by Claude Code'] }))

await $.tool.call({ tool: 'Bash', command: 'ls' })
```